`ReviewRole` creates the IAM role `anthropic-efs-${RoleDigest}-review` (the template substitutes `${RoleDigest}`) in the CloudFormation setup for a customer-held Amazon S3 bucket under Claude Platform's Enterprise Frontier Safeguards (EFS). Anthropic works with four prefixes through it. In `review-cases/` it writes, reads and lists review cases. In `review-summaries/` and `review-notices/` it writes summaries and notices. In `review-responses/` it reads and lists the customer's responses, with no ability to write, change or delete them. Transcripts cannot be read with this role.